**A second refusal doesn't prove the fix was wrong**

You chose the missing operator service account, saved, retried the code exchange at once, and were refused again. For a linked billing app in the Claude Platform OAuth beta, the fix may be right and simply not in effect yet, so pause and try once more. Should the 5-minute authorization code run out during the wait, send the customer back to approve. The delay exists because a saved Claude Console change can take a few minutes to reach `auth.claude.com`.